The Compliance API must be enabled before it can serve any Security posture data. Security posture is the page in claude.ai Organization settings that compares Claude settings with Anthropic's recommended security controls. After enablement, security tools can read two things from the API: the changes that the page records, and the current results of its controls. This applies to an organization on Claude Enterprise that has Security posture available and whose parent organization has the Compliance API enabled. A Compliance Access Key with the matching scope is also needed.